**Claude Platform**

Claude Platform, found at platform.claude.com, is where developers manage three things related to the Claude API: their API access, their usage, and their billing. It's distinct from claude.ai, which is the site for starting chats and getting back to them. The API reference, model guides, and prompt engineering material are in the Claude API documentation.